Marta is an IT administrator whose company moves offices often. She keeps the list of permitted network addresses in a text file and wants her Ruby automation to update the organization's list from it. She would like the same scripts to handle connectors and the requests made for them.

Both jobs became possible through Anthropic Ruby SDK 2.19.0, released on 2026-12-09. That version added support for reading and replacing the IP allowlist, so her script can read the current list and then replace it with the new one. It also added three resources to the Admin API: Connectors, Connector Requests and Connector Request Blocks.

For teams that use Claude Tag, the same release added endpoints for Claude Tag Bundle repositories and plugins. Marta needs 2.19.0 or a later version in her project for any of these.